Fourteen models, none of them from the Claude Mythos family, make up one platform's data residency list for both the Messages API and Managed Agents. Six are Opus models (4.6, 4.7, 4.8, 5, 5.5, 5.6), four are Sonnet models (4.6, 5, 5.5, 5.6), three are Fable models (5, 5.1, 5.2), and the last is Claude Haiku 5.5. These are the models that accept the `inference_geo` control over where inference runs on Claude Platform on AWS, where workspace geo cannot be configured.